Marks you set last quarter on Claude API user profiles still stand today, however much Anthropic's list of eligible companies has changed since then. You don't resend them when companies are added or dropped, and you don't resend them when the version you matched against is retired. This follows from how the zero data retention (ZDR) eligibility list is versioned: each change creates a new version, versions can be retired, and neither step alters an existing mark.